Even the best AI models will fall short in production without a foundation in understanding complex codebases, according to Anshul Ramachandran, who called that understanding the starting point for success. His company, Windsurf, has ML infrastructure roots and spent years working with large enterprises, developing systems that parse and understand such code. In Anthropic's customer case study, those systems are said to complement Claude and to allow the Cascade agent to handle production code.